128 MB is the current maximum size of one request on the native Claude API for two of Anthropic's APIs. The figure replaced a 32 MB cap that applied before Anthropic increased it. The two APIs that received the higher ceiling are the Messages API and the Token Counting API.